**How do I shut down the Docker version of the hosted research agent when I'm done testing?**

I followed tier 1 of the Claude Cookbook recipe "Hosting your agent" (the one published May 22, 2026) and have the Claude Agent SDK research agent running under Docker Compose. What's the clean way to stop it?

**Answer:** Bring the Compose project down from the recipe's Docker directory:

```bash
cd hosting/docker && docker compose down
```

Compose stops the agent container and then removes it, and it also removes the network it created for the project. In the recipe's own run, the output shows `docker-research-agent-1` stopping and being removed, followed by the `docker_default` network being removed. Each of the recipe's three tiers (Docker, Modal and Kubernetes) has a teardown step, and this command is the one for the Docker tier.